# Three Message Loop Patterns for the Zoom Windows SDK, Compared

Callbacks in the Zoom Windows SDK arrive only when the application processes Windows messages. The Windows message loop guide in the partner-built Zoom plugin for Claude offers three ways to do that.

| Pattern | Call | Use | How it ends |
|---|---|---|---|
| Non-blocking (recommended) | `PeekMessage()` | Checking conditions or implementing timeouts | A flag changes, or 30 seconds pass in the example |
| Blocking | `GetMessage()` | Main application loop | `WM_QUIT`, followed by `CleanUPSDK()` |
| Hybrid (the guide's own solution) | `PeekMessage()` | Authentication wait and main loop | Custom exit conditions such as `g_exit` |

The non-blocking pattern runs inside `while (!g_authenticated && !g_exit)`. Every pass drains the queue, measures elapsed time with `std::chrono::steady_clock`, returns false once 30 seconds have gone by, and sleeps 100 milliseconds to avoid CPU spinning. The draining step looks like this:

```cpp
MSG msg;
while (PeekMessage(&msg, NULL, 0, 0, PM_REMOVE)) {
    TranslateMessage(&msg);
    DispatchMessage(&msg);
}
```

The blocking pattern belongs in `main()` and cleans up after the loop:

```cpp
MSG msg;
while (GetMessage(&msg, nullptr, 0, 0)) {
    if (msg.message == WM_QUIT) {
        break;
    }
    TranslateMessage(&msg);
    DispatchMessage(&msg);
}
CleanUPSDK();
```

The hybrid approach keeps non-blocking processing in both places. Its main loop sets `g_exit = true` when it sees `WM_QUIT`, does other work such as `ProcessVideoFrames()` after handling messages, and sleeps 100 milliseconds on each iteration.